Omar's inventory agent runs on Claude Haiku 4.5 with a fixed reasoning allowance. It reasons once at the start, then checks warehouse stock, supplier prices, and shipping times without pausing to reason about what each lookup returned.

He is using extended thinking (thinking type `"enabled"` with `budget_tokens`). In that mode, Claude Haiku 4.5 thinks between tool calls only when the request includes the `interleaved-thinking-2025-05-14` beta. Thinking between tool calls is called interleaving, and adding the beta turns it on for Omar's agent.

The same beta interleaves on Claude Opus 4.5, Claude Sonnet 4.5, Claude Opus 4.1, Claude Opus 4, and Claude Sonnet 4. The last four models are usable only on platforms that still serve them. With interleaving on, Omar's `budget_tokens` value covers all the thinking blocks of one assistant turn.